Collecting all the text from a Claude Messages API reply in a shell means iterating over blocks and filtering them by type. The command below loops through the array, selects entries whose type is `"text"`, and outputs their `.text` values. It assumes `$response` contains the JSON returned by cURL.

```bash
echo "$response" | jq -r '.content[] | select(.type == "text") | .text'
```

The filter step is needed because the response field being read, `content`, is an array of blocks.